On Monday mornings, Priya, the founder of a pet food brand, wants quick answers: what her ads returned, what a new customer cost, which products sold best, and how much profit was left. She has no analyst on staff.

The Claude marketplace listing for Polar Analytics pitches the plugin with the words "Turn Claude into your data analyst." It names the kinds of questions covered: ROAS (return on ad spend), CAC (customer acquisition cost), top-performing SKUs (individual product items), profit margins and more. Those four match Priya's list.

Polar also states where the answers come from. They are grounded in consistent, reconciled data instead of raw API pulls, which are figures fetched straight from each platform. With her data connected through Polar Analytics, Priya would put her Monday questions to Claude and, by Polar's account, get answers based on the reconciled numbers.